A developer built an internal cost dashboard that estimates spending across several Claude models. It multiplies every model's input price by 0.1 to price cached prompt text, and its estimates run too high for the newer models.

With prompt caching, a cache read (reusing prompt content already stored in the cache) is priced as a share of the model's base input price, and that share differs by model:

- 2.5% on Claude Fable 5.2, Claude Mythos 5.2, Claude Fable 5.1 and Claude Mythos 5.1
- 5% on Claude Opus 5.6, Claude Opus 5.5, Claude Sonnet 5.6 and Claude Sonnet 5.5
- 10% on other models, such as Claude Opus 4.8

The dashboard needs a per-model rate. Claude Opus 4.8 reads cost $0.50 per million tokens (10% of $5), Claude Opus 5.6 reads cost $0.20 (5% of $4), and Claude Fable 5.2 reads cost $0.20 (2.5% of $8).